**`detectSignals` in the Zoom plugin's routing sample**

`detectSignals` is a function in the minimal TypeScript routing implementation shown in the `zoom-general` skill of the Zoom plugin (Anthropic's knowledge-work-plugins repository). It lowercases the query and returns six flags, each true when the query contains any keyword from that flag's list. The flags cover custom meeting UI, custom video, REST, webhooks, OAuth and MCP.

```ts
const hasAny = (q: string, words: string[]) => words.some((w) => q.includes(w));

function detectSignals(rawQuery: string) {
  const q = rawQuery.toLowerCase();
  return {
    meetingCustomUi: hasAny(q, ['zoom meeting', 'custom ui', 'component view', 'embed meeting']),
    customVideo: hasAny(q, ['video sdk', 'custom video session', 'peer-video-state-change']),
    restApi: hasAny(q, ['rest api', '/v2/', 'create meeting', 'list users', 's2s oauth']),
    webhooks: hasAny(q, ['webhook', 'x-zm-signature', 'event subscription', 'crc']),
    oauth: hasAny(q, ['oauth', 'pkce', 'token refresh', 'account_credentials']),
    mcp: hasAny(q, ['zoom mcp', 'agentic retrieval', 'tools/list', 'semantic meeting search']),
  };
}
```